`roles/aiplatform.user`, the Agent Platform User role in Google Cloud IAM, includes the `aiplatform.endpoints.predict` permission. That permission is what the calling identity needs before it can use Claude Models on Google Cloud (Google managed), the Google-operated Claude offering. Agent Platform User is one suitable role, and another IAM role also qualifies if it contains the same permission. Alongside the role, the developer needs a Google Cloud project that is able to use Agent Platform.